A recent bootcamp graduate wrote a long function for the Computer Use Demo. It does several jobs, uses variables named `x` and `tmp`, and has a comment on nearly every line. He asks whether it is ready to submit.

By the coding standards in the demo's CONTRIBUTING.md (anthropics/claude-quickstarts), it needs four kinds of rework and one check. Variable and function names should be clear and descriptive, so `x` and `tmp` get renamed. Functions should be focused and single-purpose, so the long function gets split. All Python functions should have type hints, so each new piece gets them. Inline comments are to be avoided, and the stated reason is that code should be self-documenting. Last, the code should follow the PEP 8 style guidelines for Python.

With descriptive names and smaller functions in place, the graduate can remove the line-by-line comments.